Marisol runs online tutoring sessions through a web app, and too many lessons begin with ten minutes of frozen video and garbled sound. She wants to know ahead of time whether a student's laptop and home connection will hold up.

That is the job of the Zoom Probe SDK, as described by the probe-sdk skill in the Zoom plugin, a partner-built Claude plugin in the anthropics/knowledge-work-plugins GitHub repository. According to the skill, the Probe SDK answers a single question: `Can this user/device/network support an acceptable experience?` It asks that question before real-time media starts, so the check comes ahead of the live audio and video. For Marisol's app, the order is to run the Probe SDK first, read its answer about the student's user, device and network, and only then move on to the live session.